**Conventions for `source`, `title` and formatting in search results**

`source` and `title` are required fields of a Claude API `search_result` block, and each citation repeats the values you supplied. A good `source` is a clear, permanent URL, written in the same format throughout the application. A good `title` is descriptive and accurately reflects what the result contains. Formatting should also stay consistent from one result to the next.

```json
{
  "type": "search_result",
  "source": "https://docs.company.com/api-guide",
  "title": "API Documentation",
  "content": [{ "type": "text", "text": "All API requests require an API key." }],
  "citations": { "enabled": true }
}
```